With several transactions still uncategorized, a food truck owner wants his estimated tax payment today anyway. The `tax-prep` skill in Anthropic's small-business plugin places a gate before Step 2, the tax calculation: Claude is told not to calculate anything until the books in scope are settled.

When items are still open, Claude says what they are and what they do to the tax number. The skill's sample message reads: "Eleven transactions are still uncategorized, totalling USD 6,800. Until those are coded, your estimate could be off by roughly USD 1,500 either way. Categorize them, or tell me to proceed and I'll state it as an assumption."

The owner can take either route. If he proceeds anyway, the open items appear in the deliverable as a stated assumption, not a footnote.